**Q: I've heard Anthropic can turn down a venture firm's partner application and never say why. Is that right?**

That's correct. For the Anthropic VC Partner Program, Anthropic's partnership program for venture capital firms, eligibility is "determined at Anthropic's sole discretion." The company reserves two rights in particular. It can reject any application, and it can modify the criteria it uses to evaluate VC partners. Anthropic states that it may do these things "without providing specific reasons for such determination." A firm that looks like a good match on paper therefore has no guarantee of acceptance, and a firm that is declined may not receive an explanation.